**Questions and answers about Quality Supervisor**

**Where is Quality Supervisor listed, and what is it?**
It appears in the Claude marketplace at claude.com/marketplace/plugins/quality-supervisor. The plugin is presented there as "Agentic QA quality-intelligence for Qase."

**How does it relate to Qase?**
Qase is the system of record, and the plugin is driven through the Qase MCP server.

**What ground does it cover?**
By the listing's account, it handles coverage gaps, failure triage and root-cause, and flakiness vs. regression. It also covers release-readiness gating, a visual quality pulse for any period, and branch impact analysis with a regression checklist. Linking autotests (automated tests) to Qase cases by meaning completes the list.

**How many analysis components are there?**
There are eight. Three begin with "analyzing": `analyzing-change-impact`, `analyzing-test-coverage` and `analyzing-test-flakiness`. The other five are `assessing-release-readiness`, `linking-test-cases`, `prioritizing-automation-candidates`, `reporting-quality-pulse` and `triaging-test-failures`.

**Which component links autotests to cases, and on what basis?**
That is the job of `linking-test-cases`, which connects a repository's autotests to Qase test cases by meaning.

**Does linking change the test code?**
Yes, once the mapping is confirmed. The component proposes a mapping for confirmation, and it then writes the confirmed case IDs into the test code.

**What form do the written IDs take?**
They follow each Qase reporter's own syntax.